**Q: I heard the claim chart skill always ends with the same fixed five options for what to do next. True?**

Only partly. The `/claim-chart` skill in Anthropic's claude-for-legal `litigation-legal` plugin does tell Claude to close with a next-steps decision tree, as defined in the `## Outputs` section of CLAUDE.md, the configuration file that the skill loads at the start. That tree has five default branches: draft the X, escalate, get more facts, watch and wait, and something else. They are not fixed, though. The skill calls them "a starting point, not a lock-in" and tells Claude to customize the options to what it just produced. The choice among them belongs to the attorney: "The tree is the output; the lawyer picks."